An agency account manager, Priyanka, has been asked to check what comes bundled with a creator-marketing add-on before her team puts it into Claude. She needs the parts listed plainly.

The Hermoso Creators & Affiliates plugin in the Claude marketplace shows four items under "What's included." The first is Hermoso Creator Campaigns, which connects to `app.hermoso.ai`. The other three are skills. The `find-creators` skill searches organic TikTok, Instagram Reels and YouTube for creators in a niche. The `review-campaign-posts` skill reviews what creators submitted to a Hermoso creator campaign. The `run-creator-campaign` skill sets up and runs a campaign in which the brand pays creators for posts about it. Priyanka can report one connection to Hermoso's app and three skills that cover finding creators, running a campaign and reviewing submissions.